`Properties`, a field of `anthropic.ToolInputSchemaParam` in the Claude Go SDK, lists a custom tool's arguments as a `map[string]any`. Each key is an argument name and each value is another map describing it, so no struct tags are written. The surrounding `anthropic.ToolParam` sets its other fields in two styles: `Name` takes a plain string, whereas `Description` goes through `anthropic.String`.

```go
addTool := anthropic.ToolParam{
    Name:        "add",
    Description: anthropic.String("Add two integers"),
    InputSchema: anthropic.ToolInputSchemaParam{
        Properties: map[string]any{
            "a": map[string]any{"type": "integer"},
            "b": map[string]any{"type": "integer"},
        },
    },
}
```